**Glossary for Claude-based support ticket routing**

**User intent category.** A label for what the customer wants when opening a ticket. Anthropic's example taxonomy for routing with Claude has twelve: technical issue, account management, product information, user guidance, feedback, order-related, service request, security concerns, compliance and legal, emergency support, training and education, and integration and API.

**Subcategory.** The second level of that taxonomy. Every one of the twelve intents is broken into three or four subcategories. Password reset and billing inquiries sit beneath account management, software bug and performance problem beneath technical issue, and returns and exchanges beneath order-related.

**Category definition.** The description of what belongs in a category. How effectively Claude routes tickets within a system is directly proportional to how well that system's categories are defined, so a well-defined list of intents is crucial for accurate classification.

**Condition-defined class.** A class described by a rule, such as "the customer cannot get into an account," instead of by sample tickets. Claude excels at applying the underlying rule in such cases, which is a reason to prefer it over traditional machine learning.

**Bag-of-words model.** A traditional ML technique that treats text as a collection of words. Traditional ML approaches often depend on this or on simple pattern matching, so they are a weaker fit than Claude when classification rules rest on semantic understanding.

**Routing criteria.** The factors that influence where a ticket goes and how it is prioritized. Intent is only one of them. Urgency, customer type, SLAs (service level agreements) and language might also play a part, and a team building an automated router with Claude should consider them as well.